**Does a new internal organization inherit Legacy ZDR automatically?**

*Our customer-facing Claude organization has org-wide Legacy ZDR. I expect any staff org we spin up for Enterprise Frontier Safeguards to inherit it, whenever we get around to the terms.*

Inheritance depends on the order of steps. If the organization carrying your customers' traffic has Legacy zero data retention (Legacy ZDR) for the whole organization, it's copied to a new internal organization (the one for staff use of Claude) only when you accept the Enterprise Frontier Safeguards (EFS, in beta) terms before creating that organization. Accept the EFS terms first, then create the internal organization. Doing it the other way around means Legacy ZDR isn't copied.